Some risk detection fixes on a self-hosted Claude Managed Agents server involve bringing up the Docker Compose stack, and two checks come before that step. First, confirm that your shell has no `ANTHROPIC_`, `CMA_`, `SSL_CERT_`, or proxy variables set, and switch to another terminal if it does. Second, find out which `COMPOSE_FILE` value or `-f` options started the stack so that you can reuse them. Run `docker compose up` only when both conditions hold.